"What does this grant point at?" is a column in the report that Dmitri, an IT operations analyst, builds for his Claude Enterprise organization. For some rows the cell stays empty, and he suspects missing data.

The rows come from the Claude API's beta List RBAC Role Permissions endpoint, which only Claude Enterprise organizations can use. The identifier inside each permission's `resource` object depends on the resource's `type`:

- `"organization"` carries `organization_id`, the UUID of the organization the permission applies to.
- `"connector"` carries `connector_id`, the ID of the connector the permission applies to.
- `"all_connectors"` has its `type` field and no identifier.

```json
{ "type": "all_connectors" }
```

An empty cell on an `all_connectors` row is thus the expected shape. Dmitri prints "all connectors" there, and shows `organization_id` or `connector_id` for the other two kinds.